To learn whether a custom frame was sent successfully, the Windows example Send Raw Video in the Zoom plugin tests a `ZoomVideoSDKErrors` result against `ZoomVideoSDKErrors_Success`. The result comes from a seven-argument call: three plane buffers (Y, U, V), then width, height, the Y plane size `ySize`, and rotation, set to `0`. That call, made on the stored Zoom Video SDK sender `m_sender`, is `sendVideoFrame`.

```cpp
ZoomVideoSDKErrors err = m_sender->sendVideoFrame(
    yBuffer, uBuffer, vBuffer, m_width, m_height, ySize, 0);
```